Under `inline-tools-2026-09-15`, a Claude API beta, a `tool_addition` can carry a new definition for a tool that keeps its name. This is the only append-only way to change a same-name tool's description or schema on preserved-thinking models such as Claude Opus 5.5, where rebuilding the definition invalidates earlier `thinking` blocks. An integration without the beta has two options. It can resend the first-sent bytes for the life of the conversation and accept a stale definition, or it can offer the changed text under a new tool name.